**Q: I expected GET /v1/files/{file_id} to hand me the file itself, but I only got information about it. I'm using the beta files methods in the Anthropic TypeScript SDK. What did I miss?**

That path is the metadata endpoint. The beta method `client.beta.files.retrieveMetadata` calls GET /v1/files/{file_id} and returns a `BetaFileMetadata` object.

A file's content comes from a different method, `client.beta.files.download`, which calls GET /v1/files/{file_id}/content and returns a `Response`. The `/content` suffix is the whole difference between the paths. Both methods take the file ID first and a params object second.

```ts
client.beta.files.retrieveMetadata(fileID, { ...params }); // -> BetaFileMetadata
client.beta.files.download(fileID, { ...params });         // -> Response
```